**What timestamp does a claude-for-manufacturing selection record use? I ask because the date I gave for my supplier decision didn't match the session clock.**

The field is `decided_at`, a required timestamp with a time zone. It records when the buyer stated the decision in the conversation with the `supplier-quote-request` skill. The plugin's supplier-bid contract covers your case directly: where the buyer gave a date that the session clock disagrees with, the record takes the buyer's date and marks the time as not known. In the ordinary case the value has a full time and offset, as in the contract's sample selection record:

```yaml
decided_at: 2026-10-27T10:05:00-04:00
```